**Q: I assumed that participants lost to follow-up would be handled under Study Assessments in a protocol from the clinical-trial-protocol skill. Is that where they go?**

They go one section earlier. In the table of contents of this skill from Anthropic's anthropics/healthcare repository, Lost to Follow-Up is 7.3. It follows 7.1 Discontinuation of Study Intervention and 7.2 Participant Discontinuation/Withdrawal from the Study.

Section 8 (Study Assessments and Procedures) covers other ground: 8.1 Efficacy Assessments, 8.2 Safety and Other Assessments, 8.3 Adverse Events and Serious Adverse Events, and 8.4 Unanticipated Problems. Subsection 8.4 has three parts: the definition of unanticipated problems (UP), UP reporting, and reporting UPs to participants.